**Why would the OTLP HTTP exporter complain about `SeverityNumber`? All I'm doing is shipping Anthropic SDK traces from TypeScript.**

"Named export 'SeverityNumber' not found" is a version conflict. Starting at 0.300.0, `@opentelemetry/exporter-trace-otlp-http` requires a newer `@opentelemetry/api` than `@opentelemetry/sdk-trace-node` permits, so the import fails. Decide which package to keep.

To stay on `@opentelemetry/sdk-trace-node`, install an earlier exporter:

```bash
npm install @opentelemetry/exporter-trace-otlp-http@"<0.300"
```

To run the latest exporter, replace `@opentelemetry/sdk-trace-node` with these packages:

```bash
npm install @opentelemetry/api @opentelemetry/sdk-trace @opentelemetry/context-async-hooks @opentelemetry/core
```

With that second route, set up your tracer provider again the way the Anthropic SDK tracing setup does it, and register it before the first call you want traced.